**Briefing: "What happens when domain experts can finally build"**

"What happens when domain experts can finally build" was a talk at Code with Claude, given on the event's Builder stage by Jason Tangen of the University of Queensland. Its stated subject was what happens when deep domain knowledge meets AI-native tooling.

The session description anchored that subject in one case. According to it, a cognitive science professor used Claude Code to ship three production tools in six months. The professor's background, as the description gave it, was 20 years of research in expertise, decision-making and learning. In the terms of the talk's title, the professor is the domain expert, the two decades of research are the domain knowledge, and Claude Code is the tooling that was used to build.

From that case the billing moved to a prediction. The talk was presented as explaining "why the next wave of AI products will come from people who've spent decades understanding the problem." This was the argument that the session was billed as making, and it concerns products still to come, whereas the three tools and the six-month period were described as work already done.

The description therefore made two different kinds of statement. One was a report with numbers attached: 20 years of research, three production tools, six months. The other was a forecast about who will create the next wave of AI products, namely people with long experience of the problem being solved.